**A conversation about what to read before computing proofs yourself**

Two engineers were planning a client for the Access Transparency transparency log, a beta part of the Compliance API on Claude Platform. The log commits each Access Transparency event as a leaf in a signed, append-only Merkle tree.

"Where do I learn to parse what the server sends?" Priya asked.

"In two C2SP specifications," Tomas said. "One is signed note, at https://c2sp.org/signed-note, and the other is tlog-tiles, at https://c2sp.org/tlog-tiles. Between them you get checkpoints, tiles, and entry bundles. A checkpoint is the signed statement that commits to every entry so far."

"And the math for showing that an event is in the log?"

"That is an inclusion proof. Showing that today's log still extends an older checkpoint is a consistency proof. Both algorithms are in RFC 9162, along with the Merkle tree itself: https://www.rfc-editor.org/rfc/rfc9162."

Priya asked whether RFC 9162 would also tell her how to canonicalize an event's JSON.

"No, that comes from another standard. Leaves use the JSON Canonicalization Scheme, RFC 8785, at https://www.rfc-editor.org/rfc/rfc8785. So the list has four entries: RFC 8785 for leaf JSON, RFC 9162 for the tree and proofs, and the two C2SP documents for the formats."

"Is there working code to compare against?"

"Anthropic's verifier is open source. It is called `axt-verify` and lives at https://github.com/anthropics/axt-verify."

Tomas added two cautions. A generic tlog-tiles client has to support ECDSA note keys and needs a thin wrapper to send the `x-api-key` and `anthropic-version` headers. Endpoints and response shapes can also change while the log is in beta.